**The name `between_tools` confuses me. My Claude Sonnet 5.5 summarizer doesn't define any tools at all, so what will the response contain?**

Only text. When a Messages API request to Claude Sonnet 5.5 (`claude-sonnet-5-5`) sets `thinking.type` to `"between_tools"` and includes no tools, text is all that comes back. Despite its name, the value doesn't require you to supply tools: it is the value that Claude Sonnet 5.5 accepts for turning off up-front thinking, at `high` effort or lower. The known trade-off of `"between_tools"` is that progress updates still arrive as thinking blocks, so revisit your parsing if you add tools to the summarizer later. While the request stays tool-free, expect a text-only response.